A ticketing vendor announces that a bulk-refund action will arrive next month. The developer of a concert venue's box-office assistant wants it switched off before it ships, but worries that naming a nonexistent action will break tonight's requests.

It won't. The MCP connector, a beta Messages API feature for remote Model Context Protocol (MCP) servers, accepts tool names in an `mcp_toolset`'s `configs` that the server doesn't have, because a server's tools can change. This entry is valid today:

```json
{
  "type": "mcp_toolset",
  "mcp_server_name": "ticketing",
  "configs": {"bulk_refund": {"enabled": false}}
}
```

A misspelled tool name is accepted on the same grounds, so a successful request doesn't prove that the name matches a real tool. The server reference is treated differently: `mcp_server_name` must match a server defined in `mcp_servers`, here one whose `name` is `ticketing`.